Friday afternoon, and the engineer behind a veterinary clinic's Claude-powered intake assistant is ready to launch 600 test conversations through a freshly written harness. Nobody has yet confirmed that the scoring code reads the right field.

The harness is an eval: a set of inputs, a runner that sends each one through the app, and a grader that scores each output. Before the first paid full run, the runner and grader should be audited, and the Claude API skill includes an eval audit checklist for this. The audit takes minutes and catches most wiring bugs before they cost a full pass. At minimum, the engineer sends known-good and known-empty answers through the whole pipeline, tries bad responses on any model acting as judge, induces an API error to see how it is recorded, and compares the small trial run's noise with the hoped-for improvement.